An owner who needs the books closed, cash forecast, payroll prepared, reports created, leads answered, proposals drafted and marketing campaigns run can hand that preparation to prebuilt workflows and sign off on the results. Anthropic packages these ready-to-run workflows as Claude for small business. The stated aim is to let owners take on more work while the decisions stay with them.